**Our ops scripts have used `POST /v1/organizations/tunnels/{tunnel_id}/archive` for a while. That's still the long-term way to retire MCP tunnels, right?**

Not for the long term. That beta Admin API endpoint is deprecated: `/v1/tunnels` on the Claude API supersedes it, and the old route will be removed once a migration window ends. Your scripts keep working during that window with the `mcp-tunnels-2026-05-19` beta header and the `org:manage_tunnels` scope, but they will lose the endpoint afterward.

Plan to move them to `/v1/tunnels`, which takes the `anthropic-beta: mcp-tunnels-2026-06-22` header and a WIF token with the `workspace:manage_tunnels` scope.